**Q: How can I tell from Terraform who is able to see an Anthropic environment?**

Read the `scope` attribute of the `anthropic_beta_environment` data source in the Anthropic Terraform provider. It is a read-only String that reports the environment's visibility scope, and it has two available values. "organization" means the environment is visible to all accounts. "account" means it is visible only to the owning account.

```hcl
data "anthropic_beta_environment" "example" {
  environment_id = var.environment_id
}

output "visible_to_all_accounts" {
  value = data.anthropic_beta_environment.example.scope == "organization"
}
```

Because `scope` is read-only in the data source, you can inspect it here but not set it.